Not every manual setting edit in claude.ai or Slack is blocked under Claude Tag read-only mode. If the Claude Tag API (beta, limited to Claude Enterprise organizations) doesn't manage a setting, an organization owner can change it, and so can other people able to save it on a channel. One named setting is also listed as allowed outright: reply mode, `reply_mode`. Because the later change wins, a manual edit to it can replace a value set through the API.